While an agent is still merging ferry timetables from dozens of operators, the aggregator's developer spots swapped departure ports in early output and wants to fix the agent's prompt right away.

The job is a dynamic workflow run on Claude Managed Agents (beta), and the workflow that the agent wrote can't be obtained while a run is open. The normal course is to wait for the run to end, which `workflow_run.status_ended` reports, then ask the agent for the workflow in a paid turn once the work is done, and edit afterwards.

Three situations lift the wait: the run is paused, its state is unclear, or it could go on for hours. The developer then makes the change from what is readable, namely the phases in `workflow_run.created` and what each thread was first told, and records that the change is an inference from the run's events and threads, not from its workflow.